**Which algorithm handles lexical search in RAG?**

A retrieval-augmented generation (RAG) pipeline that must match exact terms needs lexical search, the classic kind of text search, and an algorithm to carry it out. A popular choice for that job, and the one covered in Anthropic's Claude with Google Cloud's Vertex AI course, is Best Match 25, usually shortened to BM25.